**The link that stopped working over the weekend**

On Friday afternoon, Priya, an Owner at a design agency that uses Claude Desktop, requested a file of invitations and role changes. On Monday she clicked the link in her inbox and got nothing. She had also hoped to reach back a full year.

Two limits of the audit log export in the Enterprise Admin Console explain this. The export, a zipped CSV file of events, is delivered by email as a download link that expires after 24 hours, so Friday's link had lapsed. An export can also cover only dates within the past 180 days, which rules out a full year.

Priya returns to **Organization settings > Desktop 3P > Telemetry & updates**, clicks **Export logs** under **Compliance**, picks dates within the past 180 days, clicks **Export**, and downloads the file the same day.